The cache probe, a scratch script for testing Claude API prompt caching, makes exactly two calls. It takes one request that is representative of the project's workload and sends it twice. The two requests must be byte-identical, with the second an exact repeat of the first. The usage figures on the second response then show whether anything was read from the cache.